**I set `BASH_MAX_TIMEOUT_MS` in `env` on the Enterprise Admin Console's Claude Code page. Will Claude Desktop's SSH and WSL sessions pick it up?**

No. In Claude Desktop 20.24353.0 or later, the timeouts and size limits in `env`, such as `BASH_MAX_TIMEOUT_MS`, apply to Code sessions outside SSH and WSL. The same holds for variables that turn off a feature, such as `CLAUDE_CODE_DISABLE_BACKGROUND_TASKS`. SSH and WSL sessions follow only the fields on the **Desktop 3P** pages and, in Claude Desktop 20.24353.0 or later, some `env` variables from that JSON. Those include telemetry and Web Fetch variables such as `DISABLE_TELEMETRY` and `CLAUDE_CODE_DISABLE_WEB_FETCH`, unless a launcher on the host drops them.